**Questions about who enforces what in a Keycloak setup for Managed Agents**

*What part does Keycloak play?*
Keycloak is open-source software for identity and access management. Run as an authorization server, it can accept workload authorization grants signed by a self-hosted Claude Managed Agents deployment and issue tokens for an MCP server.

*Can a step be left out if the setup seems to work?*
No. A grant's `typ`, `agent_id`, and `resource` go unchecked by Keycloak, and the setup steps exist to make up for those checks.

*May an agent and its subagents share one Keycloak user?*
They may not. Separate users are what stands in for the `agent_id` check, so each agent and each subagent has one. The user joins no group, and its **Role mapping** tab lists only the roles for that agent's scopes. The automatically added `default-roles-` role does not need to be removed.

*Does Keycloak refuse a token to an agent that is missing a role?*
It still issues one. The token is stopped only at the MCP server, by its audience check and its scope check, so the server's owner has to complete the MCP server setup.

*What is the deployment operator's share of the work?*
The operator gives the Keycloak administrator each existing agent's ID and scopes. For the realm, the operator lists the full URL of its one MCP server and nothing else, and no other server may sit under that URL's path.